**Lab handout: installing Foundry support for Claude in Go, Rust, C# and PHP**

*Background.* Claude in Microsoft Foundry makes Claude models reachable through Azure-native endpoints and authentication, including features like the 1M-token context window. An SDK is one of three ways in, alongside direct HTTP requests (cURL, for instance) and the `ant` CLI. Anthropic's client SDKs handle Foundry with either a platform-specific package or a platform-specific client class. Complete the station for your language and note how Foundry shows up in the command.

**Station 1, Go.** Foundry is the last segment of the package path.

```bash
go get github.com/anthropics/anthropic-sdk-go/v2/foundry
```

If you will authenticate with Microsoft Entra ID, also run `go get github.com/Azure/azure-sdk-for-go/sdk/azidentity`.

**Station 2, Rust.** Foundry is a feature flag on the `anthropic` crate, and `tokio` is installed next to it.

```bash
cargo add anthropic --features foundry
cargo add tokio --features macros,rt-multi-thread
```

Entra ID users add three crates with `cargo add anyhow azure_core azure_identity`.

**Station 3, C#.** Foundry is part of the package name.

```bash
dotnet add package Anthropic.Foundry
```

**Station 4, PHP.** The command does not mention Foundry. It installs the Anthropic SDK and version 7 of Guzzle in one step.

```bash
composer require "anthropic-ai/sdk" "guzzlehttp/guzzle:^7"
```

*Debrief.* Four languages gave four shapes: a path segment, a feature flag, a package name, and no Foundry marker at all. Copying one language's naming habit into another's install command is therefore unreliable; use the exact command for each.